**Q: Just checking: the initiating-coverage template in anthropics/financial-services is a Markdown file, but the finished report is meant to be a Word document?**

Yes. `report-template.md`, in the equity-research plugin of Anthropic's repository, is an outline. It is to be converted into a professional Word document using the DOC skill, which the template also calls the DOCX skill, and it says not to generate markdown content for the actual report.

The Word document needs proper formatting, styles, headers and footers, and page numbers. Styles should stay consistent throughout for headers, body text, tables and charts, and the template says to pick a color scheme and stick to it.